Usage limit warnings appear for Claude for Government users in Claude Desktop 19.56994.0 or later, above the message box in Chat, Cowork and Code. A warning shows soon after 90% of the 5-hour limit or 75% of the 7-day (weekly) limit has been used, and the 5-hour warning can appear as early as 75%. On reaching either limit, the app states which one it is and when it resets. A large task might reach a limit before any warning appears. The warnings cover personal limits only and leave out the organization's credit balance and spend cap.